**Leaving an MCP role while keeping recognition**

A role-holder who wants to leave their position in the Model Context Protocol (MCP) project can do so whatever the role and whatever the reason. They inform the Maintainer, Core Maintainer, working group lead (WG Lead) or interest group facilitator (IG Facilitator) they work with and pass on unfinished work. Afterward their duties and privileges end, while `MAINTAINERS.md` and the release notes continue to credit them. That standing is called emeritus status.